**Where can AI help with patching, and what is the "defender's loop"?**

Anthropic's post "Seven security projects for defenders to start now" (December 18, 2026) says AI can help at each stage of patching by deduplicating and validating findings, writing the tests that are missing, and proposing fixes. It advises a gradual rollout: begin with low-risk systems, measure how often the fixes hold, and widen the scope as the evidence supports it. The defender's loop is the post's picture of how this work repeats. A team makes a one-time investment in a threat model and a sandbox, and that investment supports a recurring cycle of four stages: discovery, verification, triage, and patching.